**How do I launch Claude Code from my shell, and can I hand it the first task on the same line?**

Run `claude` with nothing after it to start interactive mode, the session where you type prompts and Claude responds:

```bash
claude
```

To include your first request at launch, add it in quotes. The form `claude "task"` still opens interactive mode, with the quoted text as the initial prompt:

```bash
claude "fix the build error"
```

Both are shell commands, meaning you run them from your terminal rather than inside a Claude Code session.